A research software engineer has locked his lab's Claude Managed Agents environment to a short list of domains, and now it needs Python libraries from PyPI. On the `anthropic_beta_environment` resource of the Anthropic Terraform provider (public beta), the setting he wants is `config.cloud.networking.limited.allow_package_managers`.

It is a Boolean that permits outbound access to public package registries (PyPI, npm, etc.) beyond those listed in `allowed_hosts`, the domains that the container can reach. On creation it defaults to `false`, and it must be `true` when `packages` are specified.

```terraform
networking = {
  limited = {
    allow_package_managers = true
  }
}
packages = { pip = ["pandas", "numpy"] }
```

Should he remove the attribute from his configuration afterwards, it keeps its current value and does not return to `false`.